Knitters use a pattern-conversion app to turn old written instructions into modern notation. One vintage sweater pattern is declined by the Claude API, with `stop_reason` equal to `refusal`. The developer rewords the request and sends it again, and the refusal returns.

When a reworded request is still declined, the next step is to ask for help. The route is to contact support, as described at https://support.claude.com/en/articles/9015913-how-to-get-support, and the message should include the request ID of the declined call.

It helps if the app stores the request ID whenever it sees a refusal, so the developer has it on hand when writing to support. Logging `stop_details.category` and `model` for each refusal also shows which prompts and models are producing them.